**Q: I'm setting up Binder Gauntlet for the first time. Am I right that the developability checks are a final gate, run once the shortlist of binders is finished?**

No, they start much earlier. The Binder Gauntlet guide, in Anthropic's anthropics/life-sciences repository on GitHub, takes you from a public target structure to a shortlist of de novo miniprotein binder designs. It ships the `binder-gauntlet` skill and tells Claude to run the skill's cheap checks at every selection round of the design session, not only at the end. You install the skill in Claude Code with these two commands:

```
/plugin marketplace add anthropics/life-sciences
/plugin install binder-gauntlet@life-sciences
```

The guide's reasoning is about cost: some recurring problems need a redesign if they surface at the end, and cost nothing to fix at round one.